Evidence for an eval audit finding takes one of four forms: the file, the function, the case ID, or the transcript line where the problem shows. An eval audit is a soundness check on the cases, harness and grader used to compare Claude models, prompts or configurations. Attaching one of these pointers makes a finding specific, as "Case 14" does in a note that an expected answer looks stale.